CLI sign-in is the credential to use on your own machine for Enterprise Frontier Safeguards (EFS) onboarding calls on Claude Platform, meaning the user profile and eligibility list calls. It can also authenticate Messages API requests, and in that case a CLI profile decides the workspace. Sign in under a CLI profile for the workspace you want, then activate the profile and confirm:

```bash
ant profile activate <profile>
ant auth status
```

The confirmation is worthwhile because a request through the wrong workspace can succeed without EFS.